Reviewing a large codebase asks a model to do three things together: keep a great deal of source text in view, reason about how the parts connect, and write correct code in response. Anthropic lists all three abilities, namely long-context handling, reasoning and coding, among the areas where current Claude models excel. That lineup includes Claude Opus 5.6, described as being for long-running agentic coding and knowledge work, and it offers a 1M-token context window.